`keepAwakeEnabled` is a boolean managed-configuration key in Claude Desktop on 3P. Its name in the app is "Allow keep awake", and it has been available since version 2.7032.0. The key lets Claude keep the device awake. When it is off, two things change: Claude never prevents the device from sleeping, and it hides its keep-awake switches.